Five people at an online tutoring marketplace have asked for their own management credential: one for a usage chart, one for workspace cleanup, and three "just in case." The Safety Cases API is available to the company's Claude Console organization, and the admin looks for a way to give out keys without that access.

No such option exists. A Console Admin API key that is created while the Safety Cases API is available to an organization can also read and respond to that organization's Safety Cases. The access can't be left out, and the key has no scopes to choose. Anyone holding a key made now at `platform.claude.com/keys/admin-keys` would get it, even if the goal is only a chart. The control that remains is to limit who can create and hold a key, so the admin turns down the spare requests and keeps the secrets she does create in a secrets manager.